**New to EFS: what should I do between hitting save and going live?**

Run a check. Send test requests containing no sensitive data to the workspace where you turned on Enterprise Frontier Safeguards (EFS, in beta on Claude Platform). Then watch the bucket that you selected under **Sealed Safety Data storage**. Once the bucket selection takes effect, new objects appear under `slab/` or `safeguards-data/slab/`. Wait 10 minutes after the first new object, and only then send real traffic.

The wait matters because Sealed Safety Data (encrypted prompts, responses, and model reasoning) might go to Anthropic-managed storage until the selection takes effect. This check proves nothing if another workspace already sends data to that bucket; in that case, ask your Anthropic account team first.